**Q: New to this. Code Review, the security guidance plugin and Claude Security all sound alike to me. How do they differ?**

Each one looks at code at a different stage. Code Review, part of Claude Code, can check pull requests automatically, in the repositories that your team chooses. The security guidance plugin is optional, and it reviews the code that Claude writes as Claude goes. Claude Security, which is in beta, works on the code you already have: it finds issues there and suggests fixes for them.